A `workspaces.type` of `all` on a Claude API telemetry destination means that the destination has no workspace list. Because there is nothing to remove an entry from, the Remove a Telemetry Destination Workspace endpoint (`DELETE /v1/organizations/telemetry_destinations/{destination_id}/workspaces/{workspace_id}`) responds with 400 for such a destination. The endpoint is meant for destinations that keep a list, under `include` or `exclude`.